A process engineer uses a CAD package other than Autodesk Fusion and asks how Claude decides what to say about linking it. She does not want a recommendation drawn from a random forum.

Step 12 of the `onboarding` skill in the Claude for Manufacturing plugin sets an order of checks for each system outside the four supported connectors (Microsoft 365, Oracle NetSuite, Infor M3, Autodesk Fusion). The registry row for the system comes first. Next is a search for a vendor-published MCP, limited to the vendor's domain or the vendor's docs. Last come the registry's access tier and what the `custom-connector` skill would need.

Web search may not be available in her session. In that case the skill tells Claude to say so and to give the line *"not in our registry — check your vendor's docs"*.